With a client presentation two days away, an analyst at a boutique advisory firm needs a spreadsheet that colleagues can check and a single page the partners can show in the meeting. He wants to know what he will receive at the end.

The merger-model skill, part of the investment-banking plugin in Anthropic's anthropics/financial-services repository, specifies two deliverables in Step 7. The first is an Excel workbook containing:

- an assumptions tab
- sources and uses
- a pro forma income statement
- an accretion/dilution summary
- sensitivity tables
- breakeven analysis

Pro forma refers to the combined company after the deal, and accretion/dilution is the resulting rise or fall in earnings per share. The second deliverable is a one-page merger consequences summary for a pitch book. The workbook serves the analyst's reviewers, and the summary is the page for the partners.